**`credential_host_restricted` has two request contexts**

`credential_host_restricted` can answer a request about a Bundle's credentials or a request about its domain entries in the Claude Tag API (beta, Claude Enterprise only). For a credential, the message begins with `allowed_hosts` or `auth.token_endpoint`. For a domain entry, it is:

```text
match.hosts: a network rule of the organization that this API cannot change blocks requests to a host
```

The status is `400` in both contexts.